If Claude's answers in a chat miss changes just made to an attached Google Doc, the attachment may be older than the edits. Adding the file again in a new message brings in the current version. Asking Claude to read it from Drive also works, provided the Google Drive connector is on in that conversation. The gap exists because picking a file with **Add from Google Drive** gives Claude a copy taken at the time of picking.